`skills-dir` is a source type with no fields that has meaning only in two managed Claude Code keys, `strictKnownMarketplaces` and `blockedMarketplaces`. It refers to `@skills-dir` plugins, which load from `~/.claude/skills/` or a project's `.claude/skills/`. Any `strictKnownMarketplaces` allowlist, even an empty one, stops Claude Code loading them from both locations. To keep them loading, add this entry to the allowlist and leave `strictPluginOnlyCustomization` unset:

```json
{ "source": "skills-dir" }
```